On Claude Platform, a beta header unlocks experimental features and new model capabilities before they become part of the standard API. Web domain restrictions, which limit the hosts that `web_search` and `web_fetch` can reach, have exactly one required beta header, `managed-agents-2026-04-01`. It applies to Managed Agents. The Messages API version of the feature has Available status, with no required header listed.